An IT coordinator at a small architecture firm hears from a partner who wants a big, custom deadline board made by Claude on his Home Screen. The partner's iPad offers no such option, and nobody knows whether the device is to blame.

The feature he wants is custom Home Screen widgets in Claude for iOS, in beta on the Pro, Max, and Ultra plans. It needs the latest version of the Claude app on an iPhone with iOS 26.4 or later, or an iPad with iPadOS 26.4 or later. On older versions, the entry called Widgets isn't in the Add Widget list, so the coordinator should check the system version and update both the device and the app.

One size has a stricter requirement. The extra large widget needs an iPhone with iOS 27.